**MCP Apps in Claude: interactions the app handles itself**

An MCP App, an interactive interface that appears within Claude's conversational flow, handles five kinds of interaction in its own UI. The first is direct manipulation, such as sliders, toggles, and selections. The second is filtering or sorting data that the app is already displaying. The third is expanding and collapsing content sections. The fourth is confirming or executing a prepared action, such as "Mark complete," "Send," or "Save." The fifth is interacting with visualizations, including hover states and clicks on data points.